The `modernize-transform` command in the code-modernization plugin sets a strict rule for comparison tests, the tests that check a rewritten module against the legacy system's behavior. When such a test's legacy oracle (the reference for what the old code does) or its fixture is missing, the test must "fail, never skip". The command also covers the case where the oracle could not be reached: Claude is told to fix that problem and not to report the suite as passing.